**Q: Beyond answering customer questions, what harder work could Gradient Labs take on?**

Anthropic's case study names money laundering and fraud investigations as examples. It says that, with Claude as its core AI foundation, Gradient Labs can tackle advanced customer operations use cases of that kind. The company, which builds an AI-powered support platform for financial institutions, is described as continuing to refine that platform to handle complex scenarios while maintaining the regulatory compliance and quality standards that financial services demand.